To reconstruct what a recruiting platform's interview-scheduling agent did in its final minute, a developer reads the session history. Every calendar call is marked interrupted, yet a candidate holds a fresh invitation.

On a self-hosted Claude Managed Agents server, the history isn't a full account of tool activity after a pause. MCP tool calls and custom tool calls that were already sent can finish even when they appear as interrupted. MCP tool listings can retry, and web searches and fetches can run without showing up in the history. The place to look is each tool's own records, here the calendar service's log.

Custom tools add one more path. The recruiting application can start a custom tool call even when the agent's status is `paused`, so the developer stops the application too.